# Glossary: message threads on the Claude Messages API (beta)

**Message thread.** A conversation that the Messages API keeps on the server briefly, controlled by the `thread` request field. It exists only on the Messages API, and no API call lists, reads or deletes one.

**Session thread.** A thread inside a Claude Managed Agents session. Despite the shared word, it is a different feature with endpoints of its own.

**Create request.** The opening request. It has the full `messages`, `system` and `tools` of an ordinary call, plus `"thread": {"type": "create"}`. The API stores the conversation together with Claude's reply.

**Response `id`.** The handle under which the stored conversation is found. An `id` is good for one continuation.

**Continue request.** A later request that holds only the messages added since the previous response, plus `"thread": {"type": "continue", "previous_message_id": "<previous response id>"}`.

**Append-only.** The rule that a thread only grows at its end. The value of `previous_message_id` is therefore the `id` of the most recent response.

**Expiry.** The end of a thread's usable life, 5 minutes after its last request. Every response that the API stores starts the 5 minutes over. Deletion comes no later than 1 hour after the last use.

**Unstored turn.** A response that the API returned but did not add to the thread. Examples are a turn written by a fallback model and a turn that ended in a tool call truncated by `max_tokens`. Nothing in a response reveals whether it was stored.

**Own copy.** The application's record of all messages, Claude's replies included. Because storage is best-effort, this record remains the source of truth.

**Replay.** A new create request built from the own copy, sent when the API cannot continue a thread. A client needs this path from its first version.